Decisions about interview participants stay with a person, even when an AI has conducted the interview: "A person decides. Review every result yourself before acting on it." That wording is addressed to interview hosts in a Claude marketplace listing, which also says the tool gives no scores, produces no rankings and rejects no one. The listing is for Tracy AI Interviewer, from Qode.